Two departments at a university share a Slack workspace, and each asked Gareth to attach its own key for the same course-catalogue host to that workspace. He is hunting for a setting to rank one key above the other.

Claude Tag has no such setting. Credentials arrive through bundles, grouped sets of access that apply at a scope: **Slack** (every connected workspace and channel), a workspace, or a channel. Between scopes the order is fixed for the requests a credential covers: channel beats workspace, which beats **Slack**. Within the same scope, the order among overlapping credentials for one host isn't admin-configurable.

Gareth should avoid binding overlapping credentials at the same scope, since neither he nor a security review could predict which key acts. He can attach each department's key at that department's own channel instead.